**The approve response in a Claude Agent SDK `canUseTool` callback**

Approve is the response that accepts a tool call as-is. The `canUseTool` callback (`can_use_tool` in Python), which receives Claude's tool approval requests, passes the input it was given through unchanged in an allow result. The tool then executes exactly as Claude requested. The received input is `input_data` in this Python line and `input` in the TypeScript one.

```python
return PermissionResultAllow(updated_input=input_data)
```

```typescript
return { behavior: "allow", updatedInput: input };
```